# Case study: localized search across four threads

A travel-research session in Claude Managed Agents (beta, header `managed-agents-2026-04-01`) is a multiagent session. The session's agent, Planner, sets `user_location` on `web_search` to localize results. Its `predefined_agents` list of `subagents` holds Regional, Scout, and this entry:

```json
{"type": "self"}
```

Regional defines its own `user_location` and a `blocked_domains` list. Scout defines `blocked_domains` but no location.

**Which location applies?** A thread looks first at its own tool configuration, next at the agent that called it, and last at the current configuration of the session's agent.

- Regional uses its own value, which wins over any other.
- Scout, when called by Regional, takes Regional's value.
- Scout, when called by Planner, takes Planner's value.
- The self entry has no web settings and follows Planner's current ones.

`max_content_tokens`, the `web_fetch` cap on page content, resolves in the same order.

**Which domains apply?** Domain lists do not pick a winner. When Regional calls Scout, Scout obeys its own lists, Regional's lists, and Planner's current lists all at once, so a host that Regional blocks is closed to Scout during that work.

**What does an update change?** Between tasks, with the session idle, the team updates the session's tools to block another host. Every thread enforces the new list from its next turn. The self entry tracks the change directly. Regional and Scout are bound by Planner's new list, yet their own lists are untouched and stay as their definitions set them at session creation.